**Q: What writing style does the claude-for-legal clearance skill ask for? With so much it can't conclude, why isn't the memo full of caveats?**

A: The `clearance` skill in the ip-legal plugin of Anthropic's claude-for-legal repository asks for a tone that is "Crisp, concrete, honest about scope." The lawyer reading the trademark triage should know in ten seconds what it found, what it didn't, and what has to happen before anyone adopts the mark. Claude is told to avoid hedging prose because two fixed elements do the scope work. One is the guardrail at the top, which says the output is a first pass and not a clearance opinion. The other is the "this skill does not conclude" line on likelihood of confusion.